**Does the Anthropic SDK bring its own propagator and sampler for tracing calls to the Claude API?**

It relies on yours. The Claude API reads trace context from the W3C `traceparent` header, and the SDK writes that header with your application's OpenTelemetry propagator, the component that puts trace context into request headers. The header's sampled flag follows your application's sampler. When the flag is off, the API doesn't emit that request's span or the spans under it.

Check which propagator your application uses. If it is something other than W3C trace context, such as B3, add the W3C trace context propagator alongside it.